Before his team adopts a new tool, Devon, a legal operations manager, writes a one-page inventory of its parts so that the lawyers know what they are getting. His privacy colleagues have asked about a plugin for Claude, and he needs the exact names.

The Claude marketplace listing for the Privacy Legal plugin names six included components under "What's included". `cold-start-interview` learns the user's privacy practice, and `customize` changes that practice profile later. `dpa-review` checks a Data Processing Agreement against the user's playbook. `dsar-response` drafts the reply to a Data Subject Access Request. `matter-workspace` keeps each client's or engagement's context separate, and `pia-generation` produces a Privacy Impact Assessment in house format. Devon's inventory therefore has six lines: cold-start-interview, customize, dpa-review, dsar-response, matter-workspace and pia-generation.